**The credit didn't apply after I retried a refusal, and I suspect the model I picked is the problem. How would I tell?**

Read `reason` in `usage.fallback_credit`, the outcome object that fallback credit returns with the `fallback-credit-2026-07-01` beta. Two values point at the fallback model.

With `invalid_target_model`, the model isn't a permitted fallback model for this refusal. Send the retry to a permitted one.

With `variant_fields_present`, the fallback model doesn't accept some of the request's settings. The fields to take out are listed in `remove_to_redeem`, so remove those and send the retry again.

Either fix can still redeem the token, provided you make it within 5 minutes of the refusal.